Tracking which Claude chats still exist by subtracting logged deletions from logged creations gives a wrong answer once a retention policy has removed anything. The Claude Compliance API Activity Feed emits no `claude_chat_deleted` for a chat that the policy deletes, and likewise no `claude_project_deleted` or `claude_published_artifact_deleted` for projects and published artifacts. To see when an admin changed the retention policy itself, look for a `data_retention_periods` update within a `claude_organization_settings_updated` activity.